**`client.beta.organization.claude_tag` in the Python SDK**

`client.beta.organization.claude_tag` holds the Anthropic Python SDK's calls for reading Slack channels and workspaces in the Claude Tag API. `slack_channels.retrieve` takes an `slch_` ID and, as called here, returns stored values. `slack_workspaces.retrieve` takes an `slws_` ID. Set `ANTHROPIC_API_KEY` to the Enterprise Admin API key. The API is a beta (header `experimental-claude-tag-2026-10-21`) for Claude Enterprise organizations only.

```python
client = anthropic.Anthropic()

channel = client.beta.organization.claude_tag.slack_channels.retrieve(
    "slch_011CZkZmRt4vNq8sHbYw2KdX"
)
print(channel.settings.enabled)

workspace = client.beta.organization.claude_tag.slack_workspaces.retrieve(
    "slws_011CZkZnWa7xPc3uJfZe5LgT"
)
print(workspace.settings.instructions)
```